`purview_sensitivity_labels` is always absent or `null` for project files in two Compliance API places: file metadata and chat messages. The field normally reports the Microsoft Purview sensitivity labels that a file had at upload, in beta for Claude Enterprise organizations. A project file without the field can still have a label, and the Activity Feed might show it. The Activity Feed's upload activities include `claude_project_file_uploaded` and `claude_project_document_uploaded`.